Automatic import, which copies users' earlier Claude Desktop work into an Enterprise Admin Console organization, affects where that work is later sent. The app sends it to the inference provider that the console gives the user, even if a different provider handled the work originally. Scheduled tasks that arrive turned on run on that provider at their next scheduled time. Memory and instructions go to it in new conversations. Chats, tasks, and Code sessions go to it when the user continues them, and chats and tasks also go there when Claude reads them from another conversation.